`https://token.actions.githubusercontent.com` is GitHub's hosted OpenID Connect (OIDC) issuer for Actions. Every GitHub Actions workflow run can ask it for a signed identity token. In Workload Identity Federation (WIF), where that token is exchanged for a short-lived Anthropic access token to call the Claude API, the URL shows up in two places. It is the value of the `iss` claim inside the token, and it is the `issuer_url` that you register with Anthropic as a federation issuer.

```json
{
  "name": "github-actions",
  "issuer_url": "https://token.actions.githubusercontent.com",
  "jwks": { "type": "discovery" }
}
```